**Q: I've written plenty of design docs. For an MCP SEP, are a summary and the technical spec enough, or is there a fixed outline?**

A: The outline is fixed, and those two parts aren't enough. SEP-1850, the Model Context Protocol process proposal created 2025-11-20, says every SEP (a proposal stored as a markdown file) must include seven sections after its header:

```markdown
## Abstract

## Motivation

## Specification

## Rationale

## Backward Compatibility

## Security Implications

## Reference Implementation
```

A section can be short. SEP-1850's own Security Implications section is one sentence saying it adds no new considerations beyond standard pull request code review. Because SEP-1850 is Final and kept as a historical record, it shows the requirements as accepted and not any later revisions.